# How to Upload, Inspect, Download and Delete a Confluence Attachment

These steps follow the API reference of the confluence-api skill in Anthropic's claude-tag-plugins repository. `${CONFLUENCE_BASE}` stands for the site's `/wiki` root, and names in braces are IDs to fill in.

**1. Upload through v1.** Send multipart form data with the file in a field named `file`. The `comment` and `minorEdit` fields are optional, but the `X-Atlassian-Token` header is required.

```
POST /rest/api/content/{id}/child/attachment
Content-Type: multipart/form-data
X-Atlassian-Token: nocheck
```

If the filename matches one already uploaded there, the upload becomes a new version of that attachment.

**2. Find it and read its metadata.** `GET /api/v2/attachments` lists every attachment you can see, with parameters that include `mediaType`, `filename` and `status`. `GET /api/v2/attachments/{id}` returns the metadata for one of them. The `downloadLink` / `_links.download` values in that response are relative to the `/wiki` root, so they need `${CONFLUENCE_BASE}` in front.

**3. Check its history.** `GET /api/v2/attachments/{id}/versions` returns the attachment's version history. Pages, blog posts and footer comments have `/versions` endpoints of their own, such as `GET /api/v2/pages/{id}/versions`.

**4. Download the bytes.** The ad-hoc `/download/attachments/...` URLs are deprecated, and the reference prefers the v1 download endpoint. That endpoint answers with a 302 redirect, so curl needs `-L` to follow it.

```
curl -L -u email:api_token \
  "${CONFLUENCE_BASE}/rest/api/content/{id}/child/attachment/{attId}/download"
```

**5. Remove it.** `DELETE /api/v2/attachments/{id}` moves the attachment to trash. The endpoint also takes a `purge` parameter.